# How to Run tfcompat Locally in the Anthropic Terraform Provider Repository

tfcompat is the breaking-change check in the `anthropics/terraform-provider-anthropic` repository. These steps run it on a contributor's machine. The run is offline and never applies anything.

**Step 1: Confirm the prerequisites.** Two tools are needed: Go, and Terraform at version 1.15 or later.

**Step 2: Start from the repository root.** Both commands below are meant to be run from there.

**Step 3: Create a worktree for the base.** The base is the branch that your change targets. This command checks out `origin/main` into a sibling directory named `base`:

```sh
git worktree add ../base origin/main
```

If your change targets a different branch, use that branch in place of `origin/main`.

**Step 4: Run the check.**

```sh
go run -C tools/tfcompat ./cmd/tfcompat -seeds "$PWD/tools/tfcompat/seeds.json" "$PWD/../base" "$PWD"
```

The `-seeds` flag takes the path to `tools/tfcompat/seeds.json`. Two paths follow it: first the base worktree from step 3, then the current checkout, which holds your change.

**Step 5: Read the exit code.** tfcompat uses three:

| Exit code | Meaning |
|---|---|
| 0 | The change is compatible. |
| 1 | The tool found a breaking change, or a path that it could not test. |
| 2 | The tool could not run. |

Code 1 covers two different situations, so it does not always mean that a breaking change was found.